Charts, cleaned datasets and other artifacts that an agent produces need some way out of the session container. In Claude Managed Agents (beta), the way out is a location: the agent saves the artifact in one particular folder, the Files API picks it up on its own, and the developer lists and downloads it later. That folder is `/mnt/session/outputs/`. The mechanism applies to sessions in Anthropic-hosted cloud environments only, because self-hosted sandboxes do not have the folder at all.